A solutions engineer removed an old locally installed Claude for Office manifest, clicked back into Excel, and still sees the previous settings. According to the `debug` command of Anthropic's claude-for-msft-365-install plugin, clearing a sideloaded manifest calls for quitting Excel, Word and PowerPoint first and fully restarting afterwards. Removing the file or registry entry does nothing until the app re-reads it on launch, and a backgrounded app counts as still running.

Before reopening, she confirms that no process lingers. On Windows she checks Task Manager; on macOS she runs:

```bash
pkill -f "Microsoft Excel"
```

If the config is still stale after a real restart, the service-side cache has not caught up. Her choices then are to wait or to redeploy with a fresh `<Id>` in the manifest.